A conference display board should show Claude's session summaries appearing live, yet the screen stays blank. Its script reads the Claude API stream over raw HTTP and looks for a `text` field at the top level of each parsed event.

The text sits one level deeper. In the raw Server-Sent Events (SSE) stream, incremental text arrives in `content_block_delta` events, inside a `delta` object whose type is `text_delta`:

```
event: content_block_delta
data: {"type":"content_block_delta","index":0,"delta":{"type":"text_delta","text":"Hello"}}
```

The script should confirm that the outer `type` is `content_block_delta`, confirm that `delta.type` is `text_delta`, and append `delta.text` to the display. The second check matters because this event also carries other delta types, such as `thinking_delta`. These events fire for each token or chunk, so the summary builds up from many of them.